Luis maintains a chat widget for a garden center, and customers are seeing a raw list of content objects instead of Claude's sentence. He printed the whole response content when he needed only the words.

A Claude API Messages response holds a list of content blocks, and not every block has text; a `tool_use` block carries a tool name and input instead. The Claude Cookbook recipe on Pydantic and tool use (April 12, 2024), written with the Anthropic Python SDK and `claude-opus-5-5`, extracts the reply this way:

```python
final_response = next(
    (block.text for block in response.content if hasattr(block, "text")),
    None,
)
```

`response` is the object returned by `client.messages.create`. The expression returns the text of the first block that has a `text` attribute. If no block has one, `final_response` is `None`, so Luis's display code should allow for that value.